Ingrid manages releases and has an automated check that watches the release branch. She wishes the job could rewrite its own timing and instructions once a launch is over, so that she doesn't adjust them by hand.

A local scheduled task in Claude Code Desktop can do this through `update_scheduled_task`, an MCP (Model Context Protocol) tool with which a task changes its own schedule or prompt. The condition is that Ingrid takes part every time: she has to click **Run now** and approve the call on each occasion.

In practice, she writes the task's instructions to say when it should update itself. After the launch, she opens the **Code** tab, clicks **Scheduled** (**Routines** under the earlier name), selects the task, and clicks **Run now**. When the task calls `update_scheduled_task`, she approves the call in the run's session.